`client.Beta` is the namespace of the Anthropic Go SDK client that holds the Claude Managed Agents resources. Agents are reached through `client.Beta.Agents` and environments through `client.Beta.Environments`. The parameter types follow the same pattern with a `Beta` prefix; `anthropic.BetaEnvironmentNewParams` and `anthropic.BetaSessionNewParamsAgentUnion` are two examples.

```go
agent, err := client.Beta.Agents.New(ctx, anthropic.BetaAgentNewParams{
    Name:  "Coding Assistant",
    Model: anthropic.BetaManagedAgentsModelConfigParams{ID: "claude-opus-5-6"},
})
```